**I already have a policy check script. How do I get its findings to Claude when it fails inside a Claude Code hook?**

Capture the script's output in a variable, and on failure send it to stderr and exit with code 2. Claude Academy's example `PostToolUse` hook does this with `scripts/check-endpoints.sh`, which fails when a field tagged pii in the OpenAPI schema reaches a log call or a raised error:

```bash
if ! found=$("$CLAUDE_PROJECT_DIR"/scripts/check-endpoints.sh "${file#"$PWD"/}"); then
  echo "secure-api-review rule 4: a pii field reaches a log or an error message." >&2
  echo "$found" >&2
  exit 2
fi
```

Here `$file` is the edited file's path. The first `echo` states the broken rule and the second passes along what the script found. Exit code 2 shows both to Claude, which can fix the line, since the hook cannot undo the edit.